A sheet-music practice app is sold to music schools and calls Claude through Amazon Bedrock. One school is dropping to the cheaper tier. The developer's notes, based on Claude Platform guidance, say to move its traffic to "a workspace without EFS", so she starts planning an empty catch-all container.

No container is needed. Enterprise Frontier Safeguards (EFS) keeps retained prompts and responses in customer-controlled storage, and on Amazon Bedrock it works through one project per end customer. Wherever the Claude Platform pages call for a workspace without EFS, a platform on Amazon Bedrock sends requests without a project. Amazon stores and reviews any of those requests that are retained.

For the departing school, she first drops the project ID from its requests, keeping the user profile ID. She then reruns `aws bedrock put-trusted-access-program-project-enrollment` with `--opt-in disabled`. Afterward, requests that still name the project can fail with a 400 error.